Two builders do the work when Java code greets Claude Opus 5.5 through Amazon Bedrock's `bedrock-mantle` endpoint. One describes the message: the model ID, a 1024-token output limit and the user's text. The other creates the `AnthropicClient` that sends it, and it needs a Bedrock backend read from the environment. That backend comes from `BedrockMantleBackend.fromEnv()`, imported as `com.anthropic.bedrock.backends.BedrockMantleBackend`.

```java
MessageCreateParams params = MessageCreateParams.builder()
    .model("anthropic.claude-opus-5-5")
    .maxTokens(1024)
    .addUserMessage("Hello, Claude")
    .build();

AnthropicClient client = AnthropicOkHttpClient.builder()
    .backend(BedrockMantleBackend.fromEnv())
    .build();

Message message = client.messages().create(params);
```